An inattentive employee can do a surprising number of things on a laptop, including actions people are assumed to avoid because they know better. Bradley Axen of Block made that observation in an October 2026 interview with Anthropic and said it pushes Block in interesting directions. Easier security, along with relief from LLM problems like disks filling up, led him to think that much of the future of work lies in remote workstations.